**Q: Sorry if this is basic. Once I've broken the prompt cache with a change, do I keep paying on every later turn, or does it settle down?**

It depends on whether the change stays put. In Anthropic's October 20, 2026 test on the Claude Messages API (Claude Fable 5.1, Claude Opus 5.5, Claude Sonnet 5.5, and Claude Haiku 5.5, 5-minute cache, about 101,000 tokens), the follow-up request read the newly cached prefix, meaning the stored opening part of the prompt, after three kinds of change: a mid-conversation system message, a top-level effort change, and 25 tokens added to the end of the system prompt. A new status line at the front of the system prompt behaved differently: the whole prompt was written to the cache once more.